Security posture availability is a precondition for every role on claude.ai's Security posture page: unless the feature is available to the organization, not even **Owner** gives access. A second condition concerns where the role is held. It has to be held in the organization itself, because a role in the parent organization does not count. The qualifying access is **Owner**, **Primary owner**, or a custom role with **Owner access**, **Can manage**, or **Can view**, and members with none of these cannot see the page.